A live view of team workload is available without leaving a Claude conversation, and so are tracking overdue work, reviewing blockers and dependencies, logging time, and managing checklists and comments. These abilities apply to a user's Astravue workspace, and the Claude marketplace listing that describes them is the one for the Astravue App.